**Instagram plugin for Claude: what's actually in it?**

Three pieces. The Instagram plugin in the Claude marketplace includes a connector named Instagram, which connects to `mcp.lia.im`, and two components named `configure` and `inbox`. The connector is the piece that links an Instagram account to Claude. The `configure` component deals with setup: it explains how to connect an account through that connector, checks whether it is connected, and covers disconnecting. The `inbox` component does the daily work of reading, triaging and answering Instagram DMs and comments.